Before merging, Ravi wants proof that his change works. He added code to his CLI that writes a `<claude-code-hint />` tag to stderr, the line that makes Claude Code offer his official-marketplace plugin for installation, and gated it on the `CLAUDECODE` variable. He assumed he would need a full Claude Code session to try it.

An ordinary terminal is enough to test the emitter. For a tool called `example-cli`, he first sets the variable for a single run:

```shell
CLAUDECODE=1 example-cli
```

The tag line should show up on stderr. Then he runs the tool again without the variable:

```shell
example-cli
```

This time nothing extra should print. The first run confirms the hint is written, and the second confirms the tag stays silent when the variable is absent.